Claude Code rollout at enterprise scale gets hard for the same reason Claude Cowork does, according to Justin Spratt of Quantium, an Australian AI and data analytics firm: governance. He told Anthropic that a listed enterprise can't deploy Claude Code and let an engineer use it against production data without identity mapping and access controls in place. Smaller organizations have fewer constraints, which Spratt said is why pilots often happen there first.